**`strict: true` or `input_examples` for parameter type errors**

`strict: true` and `input_examples` are the two fixes in the Claude API for tool calls that arrive with wrong parameter types. The likely cause of such calls is an ambiguous schema. `strict: true` turns on strict mode for a tool definition, and it is an option only when the schema falls within the subset that strict mode supports. `input_examples` supplies sample inputs for the tool and is the alternative fix.